Sites are expected to maintain inspection-ready study files, and they face periodic audits by the sponsor's QA department as well as FDA inspections, whether routine or for cause. All study staff need ICH-GCP (good clinical practice) training. Further training covers the protocol, the electronic case report form and how the intervention is administered, especially for devices, and investigators and coordinators attend a site initiation meeting. Sponsor and site standard operating procedures come with mandatory training. Together these make up the quality assurance (QA) procedures for protocol Section 10.8 in Anthropic's clinical-trial-protocol skill (`anthropics/life-sciences`).